Priya, a finance analyst, exports September spend per model and finds that her spreadsheet covers only part of it. Her script made one request and stopped.

She is calling the Claude API's Get Cost By Dimension endpoint (`GET /v1/organizations/analytics/cost`), which is in beta and spreads its rows across pages. When `has_more` is true, the response field `next_page` holds an opaque cursor. She passes that value as the `page` parameter and keeps every other query parameter unchanged:

```bash
curl -G https://api.anthropic.com/v1/organizations/analytics/cost \
    -H 'anthropic-version: 2026-10-21' \
    -H 'anthropic-beta: analytics-usage-cost-2026-08-24' \
    -H "Authorization: Bearer $ANTHROPIC_API_KEY" \
    -d 'starting_at=2026-09-01T00:00:00Z' \
    -d 'group_by[]=model' \
    -d "page=$NEXT_PAGE"
```

Here `$NEXT_PAGE` is the cursor from the previous response. Once `has_more` is false, `next_page` is null and she has every row. A cursor can expire after a data refresh, in which case the request returns HTTP 410 and she restarts from the first page.